Kenji is laying out a panel-discussion page with four speakers and would like all four tiles in high definition. He needs to know how many sharp streams one viewer can have at the same moment.

The Zoom plugin's Video SDK Web reference sets concurrent HD limits for the Zoom Video SDK for Web: a maximum of 2 concurrent 720p subscriptions, and a maximum of 1 concurrent 1080p render. A subscription is the quality requested for a participant's video through `attachVideo()`. Four 720p tiles would exceed the limit, so Kenji can give 720p to two speakers at most.

```javascript
await stream.attachVideo(userId, VideoQuality.Video_720P); // at most 2 at once
await stream.attachVideo(userId, VideoQuality.Video_360P);
```

For the remaining tiles, the same reference suggests considering lower quality subscriptions for non-active speakers, and it recommends `Video_360P` for most cases.